**Where do OAuth tokens for an MCP server live in self-hosted Claude Managed Agents, and why might my server refuse to store them?**

They belong in a vault credential of the `mcp_oauth` kind. Vaults store the credentials that your Model Context Protocol (MCP) servers require. A self-hosted Claude Managed Agents server needs encrypted storage for this credential and refuses it unless it has either an encryption key or a secret manager.

The Kubernetes and Docker Compose installs set the encryption key for you, so they meet the requirement. If you see a refusal, confirm that one of those two options is in place. Refreshing tokens has a separate requirement: the token endpoint's exact hostname must be in `mcp.allowed_hostnames`.